**What is the "cloud browser" that Claude opened in my chat? Is it using the browser on my laptop?**

No, it's a separate browser. The cloud browser in Claude runs on Anthropic's servers. You aren't limited to watching it, though: you can take control of it yourself, do something such as sign in to a website, and then hand it back to Claude.

Keep in mind that Claude can see what you enter while you're in control, and if you sign in to a site, Claude stays signed in there for that chat or task unless you sign out first. The feature is in beta and is rolling out gradually on Pro, Max, and Ultra plans.